The prospect-intake skill in Anthropic's Claude for Financial Advisors plugin bars Claude from writing to the advisor's CRM without explicit approval. Until the advisor says yes, Claude is never to attach a file, create a record or modify a record. The prohibition extends to editing a field on a contact that already exists and was found earlier in the intake. The skill gives its reason plainly: the prospect isn't yet a client.